The deal-sourcing skill belongs to the private-equity vertical plugin in Anthropic's GitHub repository anthropics/financial-services. It describes a private equity (PE) deal sourcing workflow with three jobs: discovering target companies, checking the firm's CRM for existing relationships, and drafting personalized outreach emails to founders. Its description says to use it when sourcing new deals, prospecting companies in a sector, or reaching out to founders.